**How the commerce-agents shopping agent represents product families**

A product that comes in several versions is represented in anthropics/commerce-agents, Anthropic's repository of commerce agents, by a family record. That record has `options` and `variants`, and each variant carries `option_values` and `variant_of`. These definitions sit together with those for the cart, orders, policies and disclosures, and with the two session types `ShoppingSessionContext` and `ShoppingSessionState`. The module holding all of them is `types.py` in the `shopping_agent` package.